The Apollo.io connector for Claude lists three enrichment tools in the Claude marketplace. Enrichment here means adding details about people, such as work emails, or about companies, such as industry and headcount. One tool name refers to an organization, one to a person, and one to people in bulk:

```
apollo_enrich_organization
apollo_enrich_person
apollo_bulk_enrich_people
```